# How to let users bring their history into Claude Desktop (third-party deployments)

History import arrived for third-party (3P) deployments of Claude Desktop in v1.28929.0 (2026-08-11). These steps follow the feature as that release shipped it.

1. **Turn import on.** Set `claudeAiImport.enabled` to `true` in the deployment's configuration.

2. **Choose whether to advertise it.** `claudeAiImport.bannerBehavior` governs an optional banner on new tasks that offers the import.

   | Value | Who sees the banner |
   |---|---|
   | `off` | Nobody; this is the default |
   | `detect` | Users whose computer has earlier sessions on it |
   | `show` | Everyone, until they dismiss it or import |

3. **Send users to Settings > Import.** That is where the release placed the feature.

4. **Tell them what they can bring in.** The release accepted these sources:
   - a Claude.ai data export
   - Cowork, Code, and Chat sessions from other Claude installs on the same computer
   - Cowork, Code, and Chat sessions from an app data folder that the user picks
   - terminal Claude Code sessions

5. **Describe the layout they will find.** Five days earlier, v1.26832.0 (2026-08-06) had made the merged Chat and Cowork home the default for 3P deployments. A single composer behind the "New" button started either a chat or a task. The sidebar showed Home, with chats and tasks in one list, next to Code.

6. **Mention the first-resume confirmation.** Version 1.30096.1 (2026-08-13) changed imported sessions to ask the user once, with Trust and resume, before Claude continued them for the first time. Sessions imported before that update were included.